**Q: During a shutdown of a Claude Code self-hosted runner, how can I tell whether any end-of-session cleanup was still in progress?**

Check the runner's log. It records how many `post-session` lifecycle hooks are still running at two moments: when the drain (the runner's graceful shutdown) starts, and again on a forced exit, which happens when a `SIGTERM` arrives while the runner is already draining. The count lets you tell a quiet drain from one that's mid-snapshot.

The forced-exit count deserves attention in containers where the runner is PID 1 and under systemd's default `KillMode=control-group`, since a forced exit there should be treated as fatal to any hook still running. Self-hosted environments are in public beta on Team and Enterprise plans.